**Q: Bit of a bind here. Migrating to Claude Opus 5.6 means changing a tool definition, but we have long conversations in flight. What do we do with them?**

First, the risk: Claude Opus 5.6 runs a prefix check confirming that the `system` prompt, `tools`, and messages before a returned `thinking` block are unchanged. If a running Messages API conversation already has, or needs, an edit that would fail it, you have two choices.

1. Finish that conversation on your current model, without applying the migration changes.
2. Have the API drop the failing thinking blocks. On each remaining request, send `anthropic-beta: thinking-binding-controls-2026-08-01` and set `block_binding` inside `thinking` to `{"prefix_mismatch_behavior": "drop_block"}`.

The second route loses the reasoning in those blocks and is a stopgap.